**Briefing: four rules that apply across the Linear GraphQL API**

The `linear-api` skill, part of the Linear plugin in Anthropic's claude-tag-plugins repository, closes its API reference with four cross-cutting notes.

**Identifiers.** Mutations always want UUIDs. The queries `issue(id:)` and `team(id:)` also accept human-readable identifiers, such as `ENG-123` for an issue or `ENG` for a team, but that is a convenience of those two queries. Inputs named `issueId` and `teamId` do not accept them, so a caller fetches the UUID before writing.

**Text format.** Four text fields hold Markdown: `Issue.description`, `Comment.body`, `Document.content` and `ProjectUpdate.body`. Linear also stores a ProseMirror representation named `descriptionState`. The reference advises writing Markdown and letting Linear convert it.

**Removal.** Linear deletes softly. A mutation whose name ends in `Delete` sends a record to the trash, where it can be recovered for 30 days. One ending in `Archive` archives the record, which stays recoverable indefinitely. To see archived records in a connection, which is Linear's paginated list field, set `includeArchived: true`.

**Sync marker.** Mutations return `{ success, lastSyncId, <object> }`. The `lastSyncId` value can be used with Linear's sync APIs for incremental replication. A one-off call can ignore it, although `success` should always be checked.